# How to fix build and startup errors in a Zoom Meeting SDK Windows project

These steps follow the Meeting SDK Windows reference in the Zoom plugin, part of Anthropic's knowledge-work-plugins repository. They cover four errors that can appear in a Visual Studio C++ project.

**1. "Cannot open include file 'json/json.h'"**

The include path for the jsoncpp library is not configured. Install the library with vcpkg, the C++ package manager:

```powershell
.\vcpkg install jsoncpp:x64-windows
```

Then add `C:\vcpkg\packages\jsoncpp_x64-windows\include` to Additional Include Directories. Alternatively, open Project Properties → vcpkg and set Use vcpkg manifest to Yes.

**2. Unresolved external symbol "InitSDK"**

The project does not link `sdk.lib`. Two settings need entries. Put `$(SolutionDir)SDK\$(PlatformTarget)\lib` in Additional Library Directories, and put `sdk.lib` in Additional Dependencies.

**3. "sdk.dll not found" when running**

The SDK DLLs were not copied to the output directory. Add a Post-Build Event that copies them:

```cmd
xcopy /Y /D "$(SolutionDir)SDK\$(PlatformTarget)\bin\*.*" "$(OutDir)"
```

**4. `InitSDK` returns `SDKERR_INTERNAL_ERROR`**

This runtime error has two possible causes: invalid initialization parameters or missing DLLs. Confirm that every SDK DLL is in the same directory as the .exe. Next, review the values in `InitParam`, the structure that holds the SDK's initialization settings, and make sure they are valid. Finally, check that its `strWebDomain` field is "https://zoom.us".